# How to block an MCP server's skills in Claude Code

An MCP server connected to Claude Code can provide skills alongside its tools, each named `<server>:<skill>`. Permission rules decide how those skills load: a rule can block them, show a prompt each time Claude loads one, or skip the prompt. This guide covers blocking, with a server named `docs` as the example.

**1. Check your version.** Rules written as `Skill(mcp__<server>__*)` need Claude Code v2.1.331 or later.

**2. Open the rules.** In the terminal, run:

```text
/permissions
```

**3. Add the `deny` rule that matches how much you want to block.**

- One skill: `Skill(docs:pdf)` blocks the server's `pdf` skill and nothing else.
- Every skill: `Skill(mcp__docs__*)` blocks all skills from `docs`. The block also covers commands a person types, such as `/docs:pdf report.pdf`.
- Skills and tools together: `mcp__docs` shuts off both.

**4. Decide about resources.** Resources are content that an MCP server exposes for reading, such as `@docs:file://api/authentication`. None of the three rules above stops them. Even with `mcp__docs` in `deny`, normal resource reads from `docs` are still allowed.

To stop those reads, add this to `deny`:

```text
ReadMcpResourceTool
```

This rule is broader than the others. It blocks resource reads on every server rather than on `docs` alone, and it also blocks the supporting files of MCP skills that you allow. If you rely on a skill from another server, that skill's supporting files become unreadable once the rule is in place.